**Q: Hi, fairly new here. I have a long conversation going and want to change the top-level system prompt and tool list, but I've read that can invalidate Claude's earlier thinking. Is there a clean way if I'm using compaction?**

There is, in two steps, with Claude API on-demand compaction (beta `compact-2026-09-04`). First, compact the whole conversation and keep no turns, so that the returned `compaction` summary block stands in for the full history. Second, change `system` or `tools` on the next request.

This works because the block is accepted with any later `system` or `tools`. Such a change can only invalidate thinking in turns kept after the block, and here you kept none. Run the compaction request itself under the existing `system` and `tools`.